Around 90% of the engineering work at Blank Metal, counting both internal projects and client builds, is powered by Claude Code. That figure comes from Elli Rader, the firm's Chief Revenue Officer, speaking to Anthropic in a customer Q&A. For client implementations, she said, the firm deploys the API. For everything "from client-facing deliverables to internal workflows to daily tasks," the team relies on a third product, which Rader named as the firm's primary tool: Claude Cowork.